The round-0 diagnostic of the model×effort walk, the step of a Claude cost-reduction search that compares models and effort settings, takes its input from runs that are already being made. Before round 1, the unchanged configuration is run repeatedly to measure the noise bar, the minimum delta worth believing. The transcripts of those baseline repeats supply two readings for the diagnostic: output-token share and turns per task. Both are read while the bar is being measured.